**New admin here. What does the Claude Enterprise plan include on the administrative side?**

The Claude Enterprise plan's features include SSO, SCIM, audit logs, custom retention and dedicated support. SSO is single sign-on, which Claude Enterprise supports through SAML 2.0 and OIDC (OpenID Connect); your domain must be verified before you can configure it. SCIM, the System for Cross-domain Identity Management, syncs users automatically from your identity provider and is the recommended provisioning method. Audit logs track user activity, conversation events and admin changes. Custom retention lets you configure data retention windows from 30 days to indefinite.